A skill or plugin that a member publishes to their organization is refused, held until an administrator approves it, or published with no review. The Compliance API names these outcomes `off`, `review` and `open`. The organization's value is not the last word for each person, because a member's role may restrict publishing beyond it. Admins control the behavior under "Publishing", and the effective organization settings response reports it as `claude_ai_skill_publish_policy`, an entry of type `skill_publish_policy`.